**Lecture notes: laying out a cached multi-turn request on the Claude API**

*1. The stable parts.* Prompt caching depends on a prefix match: the beginning of a request has to match what was cached. Three changes in the middle of a session invalidate the cache: editing the system prompt, switching models, and adding or removing tools. An agent that wants a valid cache over a long run leaves all three alone.

*2. Where breakpoints go.* A multi-turn agent combines two mechanisms. The static system prefix receives one explicit cache breakpoint. The conversation tail, which grows every turn, is handled by top-level automatic caching, where automatic caching is available.

*3. New instructions go in the tail.* Suppose an operator decides partway through a session that a data-cleanup agent should stop modifying a particular table. Rewriting the system prompt would invalidate the cache. The harness appends a system-role message to `messages[]` instead, in this shape:

```
{"role": "system", ...}
```

The cached prefix stays intact, and no beta header is needed. The condition is model support: this works only on models that support mid-conversation system messages. Those models treat the appended message as an instruction with operator authority, not as text from the user.

*4. The fallback.* On a model without that support, the harness puts the instruction in a text block inside the user turn, wrapped in a tag:

```
<system-reminder>Do not modify the orders_archive table.</system-reminder>
```

This route also avoids editing the cached system prompt.

*5. Check before class ends.* For any mid-session change, ask whether it alters the system prompt, the model or the tool list. If the change is an instruction, find out whether the model in use supports mid-conversation system messages, then choose between items 3 and 4.